# Code review: a draft `marketplace.json` for Claude Code

A teammate submitted this `.claude-plugin/marketplace.json`, the file that lists the plugins in a Claude Code plugin marketplace:

```json
{
  "name": "my-marketplace",
  "plugins": [
    { "name": "my-first-plugin", "source": "./../plugins/my-first-plugin" },
    { "name": "lint-tools", "source": "./plugins/lint-tols", "descripton": "Lint helpers" },
    { "name": "deploy-tools", "source": { "source": "github", "repo": "your-org/deploy-tols" } }
  ]
}
```

**Caught by `claude plugin validate ./my-marketplace`**

1. There is no `owner`. It is a required field, and its absence is the kind of error reported as `owner: Invalid input`. The JSON itself parses; a syntax slip would have shown up as `json: Invalid JSON syntax: <reason>`.
2. The first `source` contains `..`, which the validator reports as invalid. Relative paths begin at the directory containing `.claude-plugin/`, so write `"./plugins/my-first-plugin"`.
3. `descripton` is a misspelling of `description`. Unknown fields in a plugin entry, or at the top level, are reported as warnings, so read the warnings too.

**Caught only when installing**

4. `./plugins/lint-tols` is a typo for a directory named `lint-tools`. A relative `source` that points at a nonexistent directory passes validation, and `claude plugin install` then fails with `Source path does not exist: <path>`.
5. `your-org/deploy-tols` has a typo in `repo`. Claude Code fetches `github`, `git-subdir` and other remote sources for the first time during install, so validation won't reveal this mistake.

After the paths are fixed, validate again. The command also checks the `plugin.json` of each relative-path plugin and prints any findings as `plugins[N] plugin.json → <field>: <message>`.